**Unit handling rule in the instrument-data-to-allotrope skill**

The unit handling rule of the instrument-data-to-allotrope skill (Bio-Research plugin, anthropics/knowledge-work-plugins) allows only units that are explicitly present in source data when converting to the Allotrope Simple Model (ASM). If a value has no unit specified, its unit is written as `(unitless)`. The skill's field classification guide adds a prohibition: "Do NOT infer units based on domain knowledge." One of its examples records a reading this way:

```json
"absorbance": {"value": 0.5, "unit": "(unitless)"}
```